`client.beta.messages.create` in the Claude Python SDK performs the summarizing step of keep-tail compaction (beta) when it is given the older slice of the history and a `compaction` argument. `KEEP_TURNS` is the number of recent turns to preserve, and `SYSTEM` is the conversation's system prompt.

```python
split = -2 * KEEP_TURNS
older, recent = history[:split], history[split:]
summary = client.beta.messages.create(
    model="claude-opus-5-6",
    max_tokens=16000,
    system=SYSTEM,
    betas=["compact-2026-09-04"],
    messages=older,
    compaction={"type": "summarize"},
)
if summary.stop_reason == "compaction":
    history = [{"role": "assistant", "content": summary.content}, *recent]
```

The history is replaced only when `stop_reason` equals `"compaction"`.